**Can our company control how long Claude keeps our chats and projects?**

*Q: I help run IT for a mid-sized firm, and we use Claude across several teams. Is there any way to decide how long our conversations stick around, or is that entirely up to Anthropic?*

A: If your organization is on a Claude Enterprise plan, you can decide it yourselves. The feature is called custom data retention controls, and it lets the organization manage how long Claude stores two kinds of data: conversations (chats) and projects. It is available to Enterprise plan customers, so check which plan you have first. Only someone with the Primary Owner or Owner role can set the periods. Data that passes its retention period is permanently deleted and cannot be recovered.